To stop an agent or workflow from Claude Code's footer, select its row and press `x`. The same key clears away the row of an agent or workflow that has already stopped running. One action handles both cases, so rebinding it in `~/.claude/keybindings.json` changes the key for stopping and for dismissing. That action is `footer:close`, found in the `Footer` context.